**Canopy build plan: notifications**

The Canopy build plan keeps notifications local to the app. It specifies toast notifications, the brief on-screen messages shown for actions such as an issue being created or saved, along with error toasts for failures and undo action toasts with a 5-second window. It rules out anything further with the line "No external push notifications (local only)". The plan is `prompts/canopy/BUILD_PLAN.md`, which describes the JIRA-like Canopy app in Anthropic's archived `riv2025-long-horizon-coding-agent-demo` repository.